An architect at an agricultural equipment dealer is sketching a parts-lookup assistant. The design borrows freely from things colleagues have mentioned seeing on Claude Platform, including letting mechanics log in with their Claude identity.

Before committing, she should strike four items, because the project runs on Claude Models on Google Cloud (Anthropic managed). MCP tunnels aren't available on this offering. Linked billing (beta) isn't available, and neither are workload authorization grants (beta). Signing in with Claude (beta), the login idea in her sketch, isn't supported either.

For the login, there is a stated alternative: to support signing in with Claude, create the app in an organization on the first-party Claude API. The MCP connector (beta) is a different feature from MCP tunnels, and it is available on Claude Models on Google Cloud (Anthropic managed).